A consultant wants to add two new lookup datasets to a claims-screening setup. One is tidy, with column names in its first row, and the other has an awkward layout. The scripts/CLAUDE.md file of the fraud-detection skill, in Anthropic's anthropics/healthcare repository, gives guidance for both.

For the dataset with a clean header, it says to just add:

```
ingest:{table, glob}
```

For the messy one, it prefers a `preprocess` step that emits a clean CSV over piling more `read_csv` options on. It gives two reasons: the resulting CSV is greppable, and the ingest stays uniform. The preprocess step runs first, and `ingest:` then reads its output normally. The skill's fixed-width `aoc` table already works this way, with `fixedWidthToCsv(…)` writing `aoc.csv` before a plain `read_csv` loads it.